**We have a monorepo plus a few service repos. Where should I launch the preserved thinking check, and could it spend money unprompted?**

Open the repository that builds your Claude Messages API requests and invoke the `claude-api` skill's subcommand there in Claude Code:

```text
/claude-api preserved-thinking-migration
```

It looks for code that edits the `system` prompt, `tools` or earlier messages, since a `thinking` block stays valid only while those are unchanged. The work has five steps: Scope, Find, Measure, Fix and Report. It does cost money, though not unprompted. The test requests and session replays are real Messages API requests, billed at the model's normal rates. The skill tells you the cost and asks for your approval before it sends them.